Suppose a Claude Managed Agents agent obeys injected instructions while rule proposals are switched off, as they are in the Run phase of the openshell-policy design in claude-quickstarts. It has no way to widen the policy its sandbox started with. If instead it simply errs or strays, that same policy limits it, being close to what the task uses, and the ceiling on its maximum access limits it too. The control at work in both cases is the agent's starting policy.